**The Project instructions setting in Claude Code**

**Project instructions** is a Claude Code setting that affects whether a repository's `AGENTS.md` instruction file is loaded. It appears in the settings panel, which opens when you type `/config` in a terminal session. If `AGENTS.md` isn't loading, confirm that the value is neither `claude-md` nor `managed-only`. The absence of the setting is also informative: a panel with no **Project instructions** entry means that this session is of a kind that can't load `AGENTS.md`.